Audit events from the Claude apps gateway are single-line JSON records on stderr, and their names include:

* `config.load`, `session.mint`, `session.refresh`
* `device.authorize`, `device.verify`, `device.callback`, `device.token`
* `auth.denied`, `access.denied`, `access.public_client`
* `inference`, `managed.serve`
* `desktop_bootstrap.serve`, `desktop_bootstrap.denied`
* `spend.blocked`, `admin.denied`, `admin.limit.upsert`, `admin.limit.delete`

Fields vary by event. Successful mint and refresh events carry `sub`, `email`, `client_ip`, and the result.